**Q: I'm building a chat UI on Claude Managed Agents with the TypeScript SDK. How can I show "pending" and then "acknowledged" for messages the user sends?**

Check `processed_at` in your stream loop. It's `null` while a `user.message` is queued and holds an ISO 8601 timestamp once the agent has processed it.

```ts
const stream = await client.beta.sessions.events.stream(session.id)

for await (const event of stream) {
  if (event.type === 'user.message') {
    if (event.processed_at == null) onQueued(event.id)
    else onProcessed(event.id, event.processed_at)
  }
}
```

You write `onQueued` and `onProcessed` to update the UI. The same check works for other events you send, though `user.define_outcome`, `user.custom_tool_result` and `user.tool_result` arrive already processed.